**`ANTHROPIC_MODEL` in `~/.zshrc`**

`ANTHROPIC_MODEL`, when exported in `~/.zshrc`, sets the default model for all future Claude Code terminal sessions under zsh, the default shell on macOS. Append the export line with a model ID, then apply it with `source`. Afterward, close the terminal completely, reopen it and run `claude`. This example makes Sonnet 5.5 the default.

```bash
echo 'export ANTHROPIC_MODEL="claude-sonnet-5-5"' >> ~/.zshrc
source ~/.zshrc
```